**My proxy drops the connection when a streamed Claude structured output goes quiet. What timeout should I use?**

Set the idle timeout higher than 30 seconds. Structured outputs, the Claude API features that make a response or a tool input follow your JSON schema, stream in pieces, and the size of those pieces might change. Your client shouldn't depend on chunks of any particular length.

The stream can also pause for a long time. While it does, the API sends `ping` events, but consecutive pings can be 30 seconds apart. An idle timeout of 30 seconds or less can therefore close a request that is still in progress. Give your client's idle timeout, and the one on your proxy, a value above that gap.